A Claude user on a Team or Enterprise plan may have a choice between two project types, provided that an owner has enabled the new version of projects (beta). In that case both the new version and the classic kind can be created. To end up with a classic project, the user looks for the Project coordinator setting during creation and, if it is shown, switches it off.